# Interview Prep: Explaining a Claude Tool Call With Thinking

**Prompt:** "A user asks Claude, through the Claude API, about the weather in Paris. Thinking is on and a `get_weather` tool is available. Describe the exchange."

**A strong answer counts turns correctly.** The exchange takes two requests but forms a single assistant turn. The first response carries the tool call, and the second carries the answer. The user message with the tool result sits inside that turn, which closes only when Claude delivers its full response.

**It shows the second request.** The question comes first, the assistant content follows exactly as it arrived, and the result is tied to the call through `tool_use_id`:

```json
{
  "messages": [
    { "role": "user", "content": "What's the weather in Paris?" },
    { "role": "assistant", "content": [
      { "type": "thinking", "thinking": "", "signature": "EqMBCkYICxIM..." },
      { "type": "tool_use", "id": "toolu_01CswdEQBMshySk6Y9DFKrfq",
        "name": "get_weather", "input": { "location": "Paris" } }
    ] },
    { "role": "user", "content": [
      { "type": "tool_result", "tool_use_id": "toolu_01CswdEQBMshySk6Y9DFKrfq",
        "content": "20°C, sunny" }
    ] }
  ]
}
```

**Follow-up: "That thinking block is empty. Can it go?"** It stays, along with its `signature`. An untouched assistant message lets Claude resume from the reasoning that led to the call. Removing every thinking block costs Claude that reasoning, and a request that comes back without an error is no evidence that nothing was lost.

**Follow-up: "Will both responses contain thinking?"** Not necessarily. Claude judges the need separately for each request, so the block ahead of the call, the block after the result, or both may be absent. The way to know whether Claude thought on a given request is to check that response for `thinking` blocks.